Cost cannot be derived and truncated outputs go unflagged in an eval report for a Claude app when the runner lacks certain data about each case. One cause is that the app's entry point, the code that turns a user input into the output, is a streaming proxy or wrapper that keeps response details hidden. A small change that only adds to its final event fixes this. The fields that event should carry, and that the runner should save for every case, are `model`, `usage` and `stop_reason`.